**Prerequisites for Claude Code with Amazon Bedrock**

The prerequisites for running Claude Code through Amazon Bedrock are three required items and one optional item. You need an AWS account with Amazon Bedrock access enabled, access in Amazon Bedrock to the Claude models you want (Claude Sonnet 4.6, for example), and appropriate IAM permissions. The optional item is the AWS CLI, installed and configured. It is needed only if you have no other mechanism for getting credentials.